# Troubleshooting: Surprises in the Compliance API Activity Feed

These entries cover behavior of the Claude Compliance API's `GET /v1/compliance/activities` feed that looks like a fault but is expected.

**Symptom: The feed contains many `compliance_api_accessed` records that nobody set up.**
One of these logging events is generated automatically for each Compliance API request. To tie one to a specific call, compare its `request_id` with the request-id header of that call's response. `request_method` is one of "GET", "POST", "PUT", "DELETE" or "unspecified", and `status_code` and `url` complete the picture.

**Symptom: `request_body` is missing or null on such a record.**
The field is optional and nullable. When present, it is a string containing the serialized JSON request body.

**Symptom: Searching logged URLs for a generated file's ID finds nothing.**
The `url` field keeps the full requested URL with its query string, but it swaps out the ID of a generated file. In its place stands `claude_gen_file_redacted.{chat ID}.{hash}`. Compute the hex SHA-256 of the whole `claude_gen_file_` ID and search for that value instead.

**Symptom: The redacted placeholder is shorter than expected.**
If the parts cannot be read from the ID that was sent, the record drops the hash, or drops both the chat ID and the hash.

**Symptom: A survey CSV has rows with no email address.**
The download that a `claude_survey_responses_exported` activity records, made by an organization admin for an in-app survey, lists one response per row. The email column stays blank when the address is no longer available, such as after the member left the organization. Rows also hold the groups, department and cost center the member was invited through, the product used to answer, the time of submission and the answers.